Hana, an analyst at a research lab, filters trace exports by one workspace and gets an empty result, even though she knows one export applies to the whole organization. The rules for the `workspace_ids` filter on the `anthropic_beta_telemetry_destinations` data source, part of the public beta Anthropic Terraform provider, point to a likely cause.

A destination covers a workspace in three cases: its `workspaces.type` is `all`, its `include` list has the workspace, or its `exclude` list doesn't have it. An organization-wide destination would therefore match any real workspace. The exception is an ID that isn't the ID of one of the organization's workspaces. Such an ID doesn't match any destination, not even one whose type is `all`.

Hana should compare the `wrkspc_...` value she passed with her organization's actual workspace IDs, since a mistyped ID produces exactly this empty result.